**Briefing for a software vendor embedding Claude in its product**

A vendor that sells a Claude-powered product to other businesses faces questions that a single-team project does not.

Payment comes first. Linked billing, a Messages API feature, lets each customer cover the Claude usage inside the vendor's product through that customer's own Claude organization. Capacity is a separate matter: service tiers allow a request to use the Priority Tier capacity of your organization.

Next are safeguards. Enterprise Frontier Safeguards provides Zero Data Retention (ZDR) to eligible organizations that use Claude's most capable models. Encrypted copies of prompts and responses, called Sealed Safety Data, are written to storage that the organization owns. Review duty moves too, because Anthropic Human Review is always off: when automated safety monitoring flags a case, the organization's own team examines it. Through the Safety Cases API, internal tools can list Safety Cases, read the flagged messages in them and send the team's response. A vendor may extend the arrangement through Enterprise Frontier Safeguards for customer traffic, with two limits. The company must be approved, and the customers must be eligible.

Finally, there is the integration path. A prototype written against the OpenAI SDK can reach the Claude API through the OpenAI SDK compatibility layer, though that layer is meant for testing and comparing models. The Anthropic SDKs offer middleware, a hook that runs the vendor's code before each request is sent and again once its response has been received. For an app built on Apple's Foundation Models framework, the Apple Foundation Models Swift package makes Claude available there as a language model.